**Q: "Overlap probe" in a Claude cost-reduction eval: meaning?**

It's a test of the smaller model working hard against the smarter model barely trying. The setting is the model × effort cost walk, where each cell is one model tier at one effort level. Suppose tier k fails the quality floor and then passes at a higher effort, becoming the incumbent with cost c*. Cells of tier k-1, the next tier down, may still be probed as long as their projected cost is under c*. Anything on tier k-1 projected at or over c* stays pruned. This overlap is the only place where the walk branches.